`claude_code_cost_usage_USD_total` is the Prometheus series that holds Claude Code cost data. Kashyap Coimbatore Murali's Claude Code ROI guide queries it in two ways once data is flowing. A plain sum gives total cost across all sessions, and adding `by (model)` breaks that cost down per model:

```promql
sum(claude_code_cost_usage_USD_total)
sum(claude_code_cost_usage_USD_total) by (model)
```

In the guide's sample output, the first query returned 0.43.